Marisol is a data engineer at a furniture retailer. The analysts have asked her to get every change in the orders database flowing into the company's data lake, reshaped along the way, and her team already uses Confluent Cloud.

The pattern she needs is called Change Data Capture (CDC), and the Streaming Skills Plugin in the Claude plugin marketplace has a skill for it, `confluent-cloud-cdc-tableflow`. According to the plugin's listing, this skill sets up end-to-end CDC pipelines on Confluent Cloud from three parts: Debezium source connectors, Flink for transformation, and Tableflow for data lake integration. Those parts line up with her request, with the connectors at the source, Flink doing the reshaping, and Tableflow handling the lake.

She should also check data formats. The listing says that the supported ones include JSON_SR and Avro.